Halfway along the identifier of a veterinary clinic's appointment-reminder writer is a container name that varies, and the part that says which service this is comes after it. An exact match keeps breaking, while cutting the identifier short would admit neighboring services.

The identifier is a SPIFFE ID issued by Idira Secure Workload Access (SWA), and a Workload Identity Federation rule decides whether its token is exchanged for Claude API access. When a pod or container name appears earlier in the ID rather than at the end, use two parts of the rule together:

1. Put the `*` in `subject_prefix` at the point where the name appears.
2. Add a `condition` that checks the rest of the ID.

The `condition` is needed because a `subject_prefix` ending in `*` grants access to every workload whose SPIFFE ID starts with that prefix.